**Where to find quick fixes for Claude Code telemetry and ROI problems**

A team that measures the return on investment (ROI) of Claude Code can run into trouble with telemetry, installation, authentication, performance or metric collection. Short solutions for common issues in each of these five areas are collected in one document, titled the Claude Code Troubleshooting Guide. Anthropic publishes it on GitHub as the file `troubleshooting.md` inside the repository `anthropics/claude-code-monitoring-guide`, and its stated focus is issues connected with telemetry and ROI measurement.